**Protecting half-finished work across an update**

Tomás leads a mobile app team whose Claude Code cloud sessions often end with edits that nobody has committed yet. The sessions run on the company's own runners in a self-hosted environment (public beta on Team and Enterprise plans). An update to Claude Code v2.1.345 or later is scheduled, and he has been asking people in chat to remember to save things.

The place to save unsaved work is the runner's `post-session` hook. Before the update, Tomás makes sure that the hook saves the work for every exit reason, not just for a clean finish. One more change applies only to runners that use the `--push-outcome-on-release` flag: each session gets a new disk. He makes these changes after updating one runner in a test environment and before updating the remaining runners.